**Density in the `k12-lesson-differentiation` Skill**

Anthropic's k12-teacher-skills repository holds the agent skills included with Claude for Teachers. One of them, `k12-lesson-differentiation`, adapts an existing lesson into versions for students below, at and above proficiency level. At Step 5, before making any document and on every path, the skill loads its output contract, `references/output.md`. Each rule in that file is a hard requirement on the content of the skill's four documents. Appearance is settled elsewhere, by the path file `rendering/claude-artifact.md` or `rendering/docx.md`.

The contract opens with density, and gives its reason: teachers consistently flag dense walls of text. Its summary of the remedy is "Structure beats prose."

At the smallest scale, a paragraph may hold no more than 3 sentences, and a longer one is split, turned into a list, or laid out with parallel items side by side. Bullets are fragments that carry one idea in roughly 15 words or fewer, and they never chain clauses with semicolons.

Tiered material has its own rule. When Below, At and Above handle the same phase of the lesson differently, the three versions sit next to one another for comparison, at about 25 words or fewer apiece. Three consecutive multi-sentence paragraphs are not allowed. An aside that runs past one sentence, such as a misconception watch-for, a confer prompt or deployment guidance, becomes a separate note.

The academic standard is quoted word for word exactly once. Every other mention, including prerequisite grounding and forward connections, uses the standard's code and a gist of at most ten words.

At the largest scale, any section with more than about half a page of continuous prose has to be reworked into a table, bullets or two sections. That restructuring takes place before any document is made.